# Four beliefs about Claude Managed Agents, checked

Developers who arrive from other agent setups often bring assumptions that do not hold for Claude Managed Agents, Anthropic's hosted agent product. Four of them are examined below.

**Belief: "My code has to drive the agent loop."** It does not. The product is hosted, so the loop is Anthropic's job. By default Anthropic operates the sandbox and the infrastructure too. An environment of type `self_hosted` moves one thing, the execution of tools, onto the developer's own worker, and Anthropic runs the loop in that case as well.

**Belief: "The model is a property of the sandbox."** The model belongs to the agent config, the versioned definition of the agent. The system prompt sits there as well, next to the tools and skills. The sandbox is described by a different object, the environment config.

**Belief: "I need my tokens before I can design anything."** Credentials bind at `sessions.create()`, which belongs to session setup. A session is one run of the agent. A developer can therefore draft the whole agent config with no token in hand and supply the credentials when the session is being set up.

**Belief: "The onboarding command always interviews me."** The interview is what `/claude-api managed-agents-onboard` does when nothing follows it. Two other forms exist:

```
/claude-api managed-agents-onboard https://...
/claude-api managed-agents-onboard deep-researcher
```

In the first line, the page at the URL takes the place of the interview. In the second, `deep-researcher` is the name of a quickstart template, and onboarding proceeds from that template.